**Letter to a new teammate, on the prompt behind our summaries**

Welcome aboard. You asked who decides what goes into the summary when our long conversations are compacted. We use threshold compaction, a beta feature of the Claude Messages API (header `compact-2026-01-12`), switched on with a `compact_20260112` edit. When input tokens reach the trigger, Claude summarizes the conversation, and a summarization prompt governs what it writes.

If we leave `instructions` unset, the prompt is a default that depends on the model. All the defaults request a summary wrapped in `<summary></summary>` tags, holding whatever is needed to carry on in a future context window. One of them warns Claude that the raw history may not be accessible and will be replaced by the summary, then asks for state, next steps and learnings.

You can steer the summary toward things like code snippets, variable names and technical decisions by passing a string as `instructions` (spelled `Instructions` in C# and Go). Your string becomes the whole prompt, so weigh two losses first.

The first is confidentiality. On Claude Opus 5.6 and Claude Sonnet 5.6, the default says to omit values that the system prompt or system messages say not to reveal, to retain the rule protecting each value, and that what the user shared may be included. Write the same instructions into any prompt of your own. Confidential values can still reach a summary, so never show one to end users.

The second is thinking. Given custom `instructions`, Claude Fable 5.2, Fable 5.1, Mythos 5.2, Mythos 5.1, Opus 5.6, Opus 5.5, Sonnet 5.6, Sonnet 5.5 and Haiku 5.5 summarize from the visible conversation alone. Details found only in earlier thinking blocks are dropped, so stay with the default prompt when the summary needs them.